**Reviewing a teammate's pull request: it bundles the Zoom SDK secret and the token-signing code into our Electron build. My instinct says neither belongs there. Am I right?**

Yes. One guardrail in the Meeting SDK Electron authentication pattern, part of the partner-built Zoom plugin in Anthropic's knowledge-work-plugins repository, reads: "Do not persist SDK secret or signing logic in Electron bundle." It covers both items in that pull request, the secret and the code that signs the token. In this pattern the Meeting SDK JWT (JSON Web Token) is generated on the backend, which returns it to an authenticated Electron client session. The Electron app works with the finished, short-lived token and sends it to the SDK's auth module.